Warehouse staff talk to an inventory agent that streams its replies and calls a stock-lookup tool. Now and then the stream ends in a refusal while the tool call is only half written, and the configured backup model never takes over.

The agent runs `claude-sonnet-5-6` with server-side fallback, a Claude API beta enabled by the header `server-side-fallback-2026-07-01`, under which the API retries a refused request on another model. This case is an exception: a refusal that arrives while a tool-use block is open in a stream is not retried by the API.

The developer has to handle it in the client. When a streamed refusal lands during an open tool-use block, the code retries the request itself and redeems the fallback credit. The `usage.iterations` field, which lists each model that ran, and `stop_details` help tell this case apart from other remaining refusals.